The manager of an online retailer's product security team already has a second agent checking every bug her scanner reports, yet her reviewers still spend afternoons dismissing flaws nobody could exploit.

For this case, where a single verification pass lets too many unexploitable findings through, Anthropic's guide "Using LLMs to secure source code" suggests trying multiple independent verifiers. A verifier is an agent that confirms whether a finding from the discovery agent, the one that searches the code, can actually be exploited. The verifiers can consider different angles or run with different models, and the team then takes the majority vote.

The guide also says to consider a separate judge, which decides between the discovery agent's result and the verification agent's result.